Two windows, the last 14 and the last 30 production days, frame the history shown by Anthropic's Claude for Manufacturing plugin. Within them it charts downtime minutes for ranked records only; output against plan, kept as a distinct series for every unit of measure with no cross-unit sum; and OEE (overall equipment effectiveness) beside separate availability, performance and quality lines. The data comes from stored `pulse_days` records, not from an earlier page. This display is the Trend panel of the morning-plant-pulse skill's Operations Command Center.